A support lead for a Windows music-lesson app keeps asking users which build of the video library they run and whether they can send logs. He would like a "Diagnostics" panel that shows the version, exports logs, and clears old exports afterwards.

The Zoom Video SDK for Windows has three utility methods on its main interface `IZoomVideoSDK` that map to those tasks. The Zoom plugin's Windows API reference declares them this way:

```cpp
virtual const zchar_t* getSDKVersion() = 0;
virtual const zchar_t* exportLog() = 0;
virtual ZoomVideoSDKErrors cleanAllExportedLogs() = 0;
```

`getSDKVersion()` and `exportLog()` both yield `const zchar_t*`, the string pointer type used across the SDK's structs and methods. `cleanAllExportedLogs()` differs: its result is a `ZoomVideoSDKErrors` value, which the panel can check. None of the three takes an argument.